**What an App Attest token represents**

Anthropic compares four authentication methods for Claude Platform: CLI sign-in, Workload Identity Federation, App Attest, and API keys. App Attest is the method built for iOS and macOS apps that call the Claude API straight from a user's device. Its credential is a short-lived access token that Anthropic issues to a device after Apple's App Attest service has shown that the installation is a genuine, unmodified build of a registered app. The app carries no API key, and the developer runs no proxy.

The token is narrow in several ways. It is scoped to one workspace, which is billed for the usage. It expires after 1 hour. It can send messages and count tokens, and it can do nothing else. This form of authentication is available only for requests sent to the Claude API at `api.anthropic.com`.

An App Attest token identifies the app and says nothing about the person holding the device, so per-user logic has to live in the app. Because anyone can install the app, it can call only the Claude models that are available to all customers. Relaxed safeguards and models that need special access, such as Claude Mythos models, are unavailable even when the organization has that access through the Cyber Verification Program or a similar program.

Apps obtain these tokens through Claude for Foundation Models, the Swift library that Claude Platform provides for Apple Foundation Models. App Attest is an authentication method that the package supports, and the package performs the attestation and fetches replacement tokens automatically. It is beta software: it requires the OS 27 betas, and its APIs might change during the beta.